**Q: Hi! First time doing this. My admin asked which console, workspace, and key actions I need for Enterprise Frontier Safeguards on Claude Platform on AWS. What do I send them?**

Send these eight, which cover the first two parts of setup (adding cloud resources, then turning the feature on for a workspace):

- Console: `AssumeConsole`
- Workspaces: `CreateWorkspace`, `ListWorkspaces`, `GetWorkspace`, `UpdateWorkspace`
- Keys: `RegisterKey`, `ListKeys`, `GetKey`

All eight appear on the "IAM actions for Claude Platform on AWS" page. Tell your admin that they aren't the whole set for Enterprise Frontier Safeguards, which is in beta. A custom policy also has to allow the storage and organization-level `aws-external-anthropic` actions, plus `sts:GetWebIdentityToken` and `sts:TagGetWebIdentityToken`.